**Must I go through the Compliance API to look up IDs for older, chat-bundle projects?**

It's one option of three. A classic claude.ai project, the kind that bundles chats, has an ID beginning with `claude_proj_`, and that is the ID you send in project tag requests to the Admin API (beta, Claude Enterprise). You can get it from:

1. a CSV export in claude.ai
2. the Analytics API
3. the Compliance API

If you choose the Analytics API, your Enterprise Admin API key needs the `read:analytics` scope. Ask your primary owner for it when the key is created, since a scope can't be added to an Admin API key afterward. The project's browser URL isn't a fourth option, because the ID shown there differs from the `claude_proj_` ID.